**`agent.version()` exists on the object I got back from creating a Claude Managed Agents agent, yet `.agent(agent.id())` has nowhere to put it. Where does it go in the Java SDK?**

Into the typed form of the `agent` argument. Besides a plain ID, `SessionCreateParams.builder().agent(...)` accepts a `BetaManagedAgentsAgentParams`, which names the agent by ID and version together:

```java
var session = client.beta().sessions().create(SessionCreateParams.builder()
    .agent(BetaManagedAgentsAgentParams.builder()
        .id(agent.id())
        .version(agent.version())
        .build())
    .environmentId(environment.id())
    .asyncTools(BetaManagedAgentsSessionAsyncToolsEnabledParams.builder().build())
    .build());
```

Both forms are valid in the Managed Agents beta, and both need an agent that already exists. Create the agent once with `client.beta().agents().create(...)` during setup, outside the request path, and reference it from each new session.